A random string between 43 and 128 characters long, created by the app and held secret, is what PKCE (Proof Key for Code Exchange) calls the `code_verifier`. Hashing that string with SHA256 produces a second value, the one that goes to Zoom, named the `code_challenge`. These definitions are given in the OAuth skill of the partner-built Zoom plugin, found in Anthropic's anthropics/knowledge-work-plugins repository on GitHub.